**A two-file template for resumable agent work**

A developer building a customer portal with Claude wants a concrete layout for handing work from one session to the next. Anthropic's guidance for current Claude models shows a pair of files. `tests.json` holds structured status: a `tests` array plus summary counts.

```json
{
  "tests": [
    { "id": 1, "name": "authentication_flow", "status": "passing" },
    { "id": 2, "name": "user_management", "status": "failing" },
    { "id": 3, "name": "api_endpoints", "status": "not_started" }
  ],
  "total": 200,
  "passing": 150,
  "failing": 25,
  "not_started": 25
}
```

Each entry has an `id`, a `name` and a `status` of `passing`, `failing` or `not_started`. Freeform notes live in `progress.txt`:

```text
Session 3 progress:
- Fixed authentication token validation
- Updated user model to handle edge cases
- Next: investigate user_management test failures (test #2)
- Note: Do not remove tests as this could lead to missing functionality
```

The notes record completed work, the next step and a standing reminder. JSON makes the schema explicit to Claude, while plain text carries context.